**How to make a short captioned video with the QuickDesign CLI**

These steps follow the QuickDesign CLI skill, the `quickdesign` plugin in Anthropic's claude-plugins-community repository.

**1. Sign in.** Authentication happens once, through a browser flow.

```bash
quickdesign auth login
```

**2. Check the models and the price.** The first two commands list the active video models and the active image-edit models. The third shows all models grouped by category, narrowed here to video, and the last returns the exact compute for one model at a given duration and resolution.

```bash
quickdesign video models
quickdesign image models
quickdesign cost --category video
quickdesign cost <slug> -d <duration> -r <resolution>
```

**3. Generate the clip.** A spoken script of 15 seconds or less fits in a single Seedance 2.0 R2V (reference-to-video) generation. The skill keeps R2V for such short scripts instead of switching to I2V (image-to-video). The prompt opens with `@Image1`, the label for the reference image, then gives the action and the quoted speech, followed by "No music score. No subtitles or on-screen text."

```bash
quickdesign video generate \
  --provider seedance \
  --reference-image ~/path/to/source.png \
  --aspect-ratio 9:16 --duration 12 --resolution 1080p \
  -o ./final.mp4 --wait \
  -p '@Image1 in the same setting. <action>. He/She says: "..." No music score. No subtitles or on-screen text. Vertical 9:16 format.'
```

**4. Add captions afterwards.** The prompt keeps on-screen text out of the generation, and captions arrive in a separate step. They are karaoke-style and come from real automatic speech recognition rather than being burned in by the video model.

```bash
quickdesign video subtitle ./final.mp4 \
  --style tiktok --language en \
  -o ./final-subbed.mp4 --wait
```